# Checklist for approving a network policy change near Claude Managed Agents sandboxes

A cluster that hosts self-hosted Claude Managed Agents in `closed` or `gateway` egress mode can be weakened by policies written for other workloads. Go through these questions before merging a new network policy or host firewall rule.

**Does it grant cluster DNS to all pods?** Sandboxes would be included, and code inside them could move data out through lookups. The policy has to exclude pods labeled `anthropic.com/role: sandbox`.

**Does it open the internet test addresses?** At startup, a sandbox in these modes tries `1.1.1.1` and `2606:4700:4700::1111` on TCP ports 53, 80, and 443. A successful connection keeps the sandbox from starting, so leave sandboxes out of the rule.

**Does it open a cloud resolver?** The same applies on TCP port 53 to Google Cloud's `169.254.169.254`, Amazon VPC's `169.254.169.253` and `fd00:ec2::253`, and Azure's `168.63.129.16`. Sandboxes need to be excluded from whichever policy or firewall rule makes one of these reachable.

**Is enforcement in place for both IP versions?** Two of the addresses above are IPv6. The network plugin must enforce policies for the IP version of each address. Where it doesn't, a sandbox that can connect fails the check and doesn't start.

**Is a DNS recheck scheduled?** The items differ in how visibly they fail. A reachable test address stops new sandboxes. Cluster DNS access granted by a policy can get past the startup checks, so healthy pods aren't evidence that the first item was handled. The documentation in your release's archive contains DNS checks, which are meant to be run at install and again whenever policies change. Add that run to the change.